A complete inventory and a first-page glance are two different reads of the same Claude Files API call in Python. For the inventory, put `client.files.list()` straight into a `for` loop, and the SDK moves through all the pages on its own. For the glance, use `.data`, which holds page one only.

```python
# every file, all pages
for f in client.files.list():
    print(f"{f.id}: {f.filename} ({f.size_bytes} bytes)")

# first page only
first_page = client.files.list().data
```

The Files API is out of beta (SDK 0.124.0 or later, no header) and isn't offered on Amazon Bedrock or Google Vertex AI.